Knowing how much quality was left on the table is usually wanted once in a Claude migration, but a cost-driven search across models and effort levels never runs its most expensive corner. Getting that number takes exactly one additional cell, kept apart from the cost walk and labeled in the plan as a quality reference. The candidates are the top tier at high effort, or the frontier tier that sits above the grid at low effort. Projects on a tight budget may omit this run, which is called the quality probe.